# Downloading a file's content with the Claude API

The Claude API returns the content of a file through its Download File endpoint, `GET /v1/files/{file_id}/content`. The endpoint has one important limit: only files generated by a tool, such as the code execution tool, can be downloaded. A file that no tool produced cannot be fetched this way.

## What the request contains

A single path parameter identifies the target. `file_id` is a string holding the ID of the File, and it sits in the URL between `/v1/files/` and `/content`.

Two headers are defined for this method, and both are optional strings:

- `anthropic-version`
- `anthropic-workspace-id`

## A complete call

The command below downloads a file from `api.anthropic.com`. The shell variable `FILE_ID` holds the file's ID, and `ANTHROPIC_API_KEY` holds the API key, which travels as a bearer token in the `Authorization` header.

```bash
curl https://api.anthropic.com/v1/files/$FILE_ID/content \
    -H 'anthropic-version: 2026-10-21' \
    -H "Authorization: Bearer $ANTHROPIC_API_KEY"
```

Of the two optional headers, this call sets `anthropic-version` to `2026-10-21` and leaves `anthropic-workspace-id` out. The shell expands `$FILE_ID` into the `{file_id}` position of the path, so retrieving the content of a different tool-generated file means changing that one variable.